**Q: I supervise at a law clinic. A colleague says the litigation-legal interview handles escalation differently for us than for big firms. True?**

Your colleague is right. The `/cold-start-interview` skill in anthropics/claude-for-legal groups practice settings three ways. Legal aid and clinic users are routed toward a supervision model built on the supervising attorney of record, the sign-off chain and review-queue mechanics.

Midsize-firm, large-firm, in-house and government users are asked for the full escalation chain, the authority ladder and the internal-contacts table. For solo practitioners and small firms without hierarchy, authority-ladder questions are reframed as "when do you call in outside counsel or a colleague for a second opinion." Escalation in that group means consult, not route for approval.